A beekeeping app calls Claude in two places. A quick tip beside the hive form should give up after one failure, while the end-of-season summary is worth several more tries. Right now both behave the same.

The Anthropic Python SDK controls this with `max_retries`, whose default is 2. A value given to the client applies to all requests, and `0` disables retries. `with_options()` sets a different count for a single request:

```python
from anthropic import Anthropic

client = Anthropic(max_retries=0)  # quick tips: no retries

client.with_options(max_retries=5).messages.create(
    max_tokens=1024,
    messages=[{"role": "user", "content": "Summarize this season's hive notes."}],
    model="claude-opus-5-6",
)
```

The count applies to the errors that the SDK retries: connection errors, timeouts, 408, 409, 429 and 5xx responses. An `x-should-retry` response header, when present, is followed instead of the status.